A user may notice that Claude has read more than 25 emails in Outlook while never showing an approval card. That is expected. Messages the user selected and the conversation on screen fall outside the count altogether, and reopening emails Claude found earlier needs no permission. Folder listings, such as one sender's messages or a folder's newest mail, are capped at 25 without approval only within one step, which is one piece of code that Claude runs. Several steps add up to a larger total. This is how the 25-email limit works in the Claude for Outlook add-in.